**`anthropic-ai/sdk` on Packagist**

`anthropic-ai/sdk` is the Packagist name of the Anthropic PHP SDK, the library for calling the Claude API from PHP 8.1.0 or higher. Its page is https://packagist.org/packages/anthropic-ai/sdk. Composer installs it under that name, here together with Guzzle, the recommended HTTP client:

```bash
composer require "anthropic-ai/sdk" "guzzlehttp/guzzle:^7"
```

The GitHub repository has a different name, `anthropics/anthropic-sdk-php`.